**Annotated Python: updating the last user message after an omitted response**

This helper is for applications that use async tools on the Claude Messages API, where a call is first answered with `status: "running"` and later with further `tool_result` blocks. It applies only when Claude's latest response was left out of `messages`, for example an empty one or one that `max_tokens` cut off mid tool call. The last `user` message is still at the end, takes the new result, and may hold one result per call.

```python
def place_result(messages, new, first_running_ids):
    """first_running_ids: calls whose first running result is in this
    message, from the application's own records. Content is a string."""
    blocks = messages[-1]["content"]
    call_id = new["tool_use_id"]
    i = next((n for n, b in enumerate(blocks)
              if b.get("tool_use_id") == call_id), None)

    if i is None:                              # A
        blocks.append(new)
    elif call_id in first_running_ids:
        if new.get("status") == "running":     # B
            return False
        blocks[i] = new                        # C
    else:                                      # D
        blocks[i] = {**new,
                     "content": blocks[i]["content"] + "\n" + new["content"]}
    return True
```

**A.** The message has no block for this call, so a running or final result is appended.

**B.** Output doesn't belong in a first running result. The block stays untouched, and the caller keeps waiting and includes this output in the final result. To deliver it earlier, send the request again and add the output as a late result after Claude responds.

**C.** The final result stands alone and should still name the work, such as its job ID. Merging both texts is accepted, but "still running" wording can lead Claude to call `wait` without reporting the outcome.

**D.** The existing block is a progress update. Both outputs are joined under the new result's `status`; otherwise the update's output is lost.

Other blocks, including the answer to a `wait` call, stay as they are.